**`user_actor` and its two fields**

`user_actor` is the sender type on Claude Platform for a flagged message sent with a personal key or a user's sign-in. A read in the Safety Cases API (beta) shows it like this:

```json
"actor": {
  "type": "user_actor",
  "user_id": "user_01JkWm4Rt7YpXc2NvBq9sZdH",
  "email_address": "user@example.com"
}
```

Both fields describe the account. In an organization with no parent organization, `email_address` is always `null`, and other organizations can get `null` there too.